`span.outcome_evaluation_start`, `span.outcome_evaluation_ongoing` and `span.outcome_evaluation_end` are the three event types specific to outcomes in Claude Managed Agents (beta). An outcome is a task that a separate grader scores against a rubric, and these events report on that grading. They are delivered on the standard session event stream, read through `sessions.events.stream` or `sessions.events.list`, together with the usual `agent.*` and `session.*` events.